**I'm writing the entrypoint for a container that `ant beta:worker poll --on-work` starts. Do I have to parse the session and work IDs myself and pass them to the Claude Managed Agents worker?**

No parsing is needed. Inside such a container, `EnvironmentWorker.handle_item()` works with no arguments, because it falls back to environment variables for anything you omit:

- The IDs come from `ANTHROPIC_WORK_ID`, `ANTHROPIC_ENVIRONMENT_ID` and `ANTHROPIC_SESSION_ID`.
- The key comes from `ANTHROPIC_ENVIRONMENT_KEY`, unless the worker has its own `environment_key`, which is checked first.
- The per-session secret comes from `ANTHROPIC_WORK_SECRET`.

`handle_item()` (also spelled `.handleItem()` or `.HandleItem()` in other SDKs) is the self-hosted entry point for one already-claimed work item. It services that item and doesn't poll for more.